Always sent, sent only when set, or left out: every zero value in an Anthropic Go SDK request body or query falls under one of these.

| Outcome | Fields | Tag |
| --- | --- | --- |
| Always sent | required primitives, required `time.Time` | `api:"required"`, no `omitzero` |
| Only when set | `param.Opt[T]` | `omitzero` |
| Left out, required or not | maps, slices, string enums, structs except `time.Time` | `omitzero` |

The behavior follows the `omitzero` semantics introduced with `encoding/json` in Go 1.24+.